**Trying to override a user's shell from above**

Nadia administers Claude Code at a media company on Claude for Teams. Several developers export a custom `ANTHROPIC_BASE_URL`, which stops her central policy from arriving, so she tries blanking the variable in that same policy. Nothing changes.

Exporting a non-default `ANTHROPIC_BASE_URL` or a `CLAUDE_CODE_USE_*` provider variable makes Claude Code skip the server-managed settings fetch. A server-managed `env` block can't clear the export, because the block travels through the very fetch being prevented.

An `env` block in endpoint-managed settings (MDM policy or a managed settings file on the device) doesn't bring the fetch back either. Claude Code checks eligibility before applying managed `env` blocks, so the value changes the session's provider selection while the fetch remains skipped. Nadia can instead deliver the policy itself through endpoint-managed settings.